Logging in to a privileged profile has a side effect in the `ant` CLI for the Claude API: naming a profile at login also switches the active profile to it, so the privileged one stays active afterwards. Undoing this takes a little preparation. Beforehand, note which entry carries the `*` in the output of `ant profile list`. Afterwards, go back to that entry, or to a different listed profile when none had the mark or the privileged one did. The command that switches back is `ant profile activate <profile>`.